Yuki's product team is counting on a new capability in the next Model Context Protocol (MCP) specification. Late in the cycle a serious defect turns up in it, and no safe repair seems possible in time. Her team asks whether the whole release will slip.

It will not. When a defect cannot be fixed safely before an MCP release, the affected feature can be removed from that release, together with the changes that depend on it. The rest of the specification is released on schedule.

Removal follows the same procedure and vote as a critical fix after hard freeze: the primary release manager coordinates a regular pull request and opens a recorded vote, which more than half of the Core Maintainers must approve. Yuki can keep the release date in her plan, but she should allow for the feature and its dependents being absent.